Tomás, a help desk technician at a logistics company, has written a calendar reminder to reinstall the Claude app on staff Macs every few weeks so nobody falls behind. He also wants to know where the app lands on disk so he can check for it.

The reminder is mostly unnecessary. Claude Desktop for macOS installs to `/Applications` and updates itself automatically when new versions are released. The exception is an organization that has turned auto-updates off through enterprise policies, which are administrator-set configurations for the app; in that case new versions do not arrive on their own.

Tomás should keep one condition in mind. For a copy in `/Applications`, users need administrator access and write permissions to `/Applications`, `Claude.app` and all contained files in order to update it.